Ilia Pankratov, CEO of the Instagram creator platform ChatPlace, said in Anthropic's case study: "Claude models come at a premium, and we chose them anyway." He explained that ChatPlace's entire product is text, namely carousels, direct message (DM) responses and Reels scripts, and that the quality of that text is its value proposition. When AI represents a creator to paying customers, he added, poor quality "destroys trust and kills retention."